**Approval is on record. What else must the payment code get right?**

*My Python `issue_refund` tool for Claude already refuses unapproved refunds. I was about to add amount and payee inputs so Claude can fill them in.*

Leave them out. The tool takes only the refund's ID:

```python
def issue_refund(refund_id: str) -> dict[str, str]:
```

After the approval check passes, the payment code has two more duties. It pays each refund only once, so a repeated call with the same approved ID doesn't send money again. It also reads the amount and the payee from your application's own record of that refund. Values for a risky step shouldn't come straight from Claude's call, because tool output that Claude reads, such as a customer's email, can contain injected instructions that try to redirect it.